A museum catalog tool imports its schema from a generator that merges pieces together: a painting is a reference to a general artwork definition plus an inline list of painting fields. Claude API requests with this schema return a 400 error:

```json
"allOf": [
  { "$ref": "#/$defs/artwork" },
  { "type": "object", "properties": { "medium": { "type": "string" } }, "additionalProperties": false }
]
```

Structured outputs, which make Claude follow a JSON Schema, do support `allOf`, with two exceptions. It fails when it holds two or more schemas and one of them directly contains `$ref`, `anyOf`, or `allOf`, which is the catalog's problem. It also fails when its schemas conflict, for example through different `type` values.

The developer can avoid both cases by writing the artwork fields and `medium` into a single object with `additionalProperties` set to `false`. Some rules differ on Claude 5.5 and earlier models.